Helping associates grow confident with AI, while human judgment and client focus remain front and center, is the aim of a set of efforts at a global investment management firm. Training is among them, along with talent development and guidance on responsible use. The firm is T. Rowe Price, and the Claude expansion it announced with Anthropic on September 10, 2026 fits within this wider AI work.